**Readers and maintainers in a shared project**

Noor runs sales enablement on a Claude Enterprise plan. She wants thirty sales reps to ask questions against her pricing playbook without altering it, while her deputy keeps the material current.

Shared Claude projects, available on Team and Enterprise plans unless an admin has turned sharing off, offer two permission levels, chosen per member.

- **Can view** members see the project's contents, knowledge and instructions, and they can chat within the project. Editing is not allowed.
- **Can edit** members can modify the project's instructions and knowledge, update member settings and actively contribute. On Enterprise plans they can also add project tags, a beta feature for tracking spend by cost code.

Noor clicks "Share project," gives the reps "Can view" and her deputy "Can edit," and clicks "Share." The reps can still chat, since viewing includes it.